A platform engineer is connecting a procurement agent over the Model Context Protocol (MCP). His questions spill across topics: who is allowed to call the agent, how events reach the client, and how it talks to systems outside MCP. He does not know whether an agent-focused group would consider those questions at all.

The MCP Agents Interest Group treats them as cross-cutting concerns. When the agent use cases it evaluates raise questions about tasks, transport, events, skills, authorization, metadata, or external interoperability, it coordinates with the relevant groups. It does not own all of those topics: transport wire formats belong to the Transports WG, and Tasks and general event delivery belong to the Tasks and Events WG (WG means Working Group). Documentation is also in its scope. The group documents agent-backed MCP use cases, its findings, and any recommendations it produces.